**`elicitation_complete`, `elicitation_response` and `plugin_notification` (Claude Agent SDK)**

`elicitation_complete`, `elicitation_response` and `plugin_notification` are notification types that reach a `Notification` hook in Claude Agent SDK sessions. The two elicitation types belong to user-prompt elicitation flows. `plugin_notification` is the type used when a mod calls `$.ui.notify`. Claude Code runs the hook for these three alongside `permission_prompt`, which covers a permission request that has waited about six seconds on `canUseTool` and requires TypeScript Agent SDK v0.3.233 or later, or Python Agent SDK v0.2.139 or later.